# IP allowlist controls compared: Claude Console and claude.ai

Claude Platform organizations and Claude Enterprise organizations both offer an IP allowlist (beta), which restricts access to listed IP ranges. The setup steps match, but the pages, labels and roles differ.

| | Claude Platform | Claude Enterprise |
|---|---|---|
| Settings page | Security page in the Claude Console (platform.claude.com/settings/security) | **Organization and access**, under **Organization settings** in claude.ai |
| Switch | **IP allowlist** toggle | **IP allowlist** toggle |
| Button for new ranges | **Add entry** | **Add IP range** |
| Way-back-in checkbox | **Allow admins to access this settings page from any IP address** | **Allow owners to access this settings page from any IP address** |

In both products, flipping the toggle has no effect until you save. Click the button for new ranges, type one or more addresses or ranges with commas between them, and press Enter. Cover each network that servers, CI, and users connect from, your current one included. Finish with **Save** and confirm.

The checkbox wording reflects a difference in roles. A Claude Enterprise admin can't change the list; only owners and primary owners can, and this holds during lockout recovery as well. Anthropic recommends selecting the checkbox in either product, so that an admin (an owner in claude.ai) can repair the list from any location. The cost is that an attacker who compromises such a session could edit the allowlist remotely.

Timing differs too. A saved change can take as long as 15 minutes to apply in either product, and in Claude Enterprise it can take longer for already-open connections, the Office add-ins, and Remote Tools.